A newly generated signing secret for an organization webhook endpoint appears in exactly one place: the response to the request that created it. A script that discards that response cannot read the value from any other Claude API response. The request in question is the beta operation Regenerate Organization Webhook Endpoint Signing Secret, a POST to `/v1/organizations/webhooks/{webhook_endpoint_id}/regenerate_signing_secret` sent with `anthropic-beta: webhooks-2026-10-07`, and the secret arrives in its `signing_secret` field.